Knowing which of an app's keywords moved from week to week starts with a baseline, which an initial full review sets by recording where the tracked keywords rank. Subsequent check-ins use two keyword-list reads apiece and are compared with a tracking log that the skill keeps itself. This is the `keyword-tracking` skill of the AppFollow AI Toolkit plugin in the Claude marketplace. Its command, `/keyword-tracking`, offers the weekly check-ins and also allows tracked keywords to be added or removed.